**The prefix check follows a block across models**

The prefix check is the preserved-thinking test that the conversation ahead of a `thinking` block is unchanged. It is not limited to the model that wrote the block: any Claude model that reads another model's block runs the check on it too. Claude Opus 5.5, for example, reads blocks from Claude Sonnet 5.5 and Claude Haiku 5.5 and checks their prefix as well. A history edit made before the switch is therefore still an edit afterward, and moving the conversation up does not clear it.